# Review notes: a `managed-settings.json` for Claude Code in Claude for Government

A teammate submitted the device-level managed settings below (an excerpt) for the Claude Code command-line tool, which is in early access in Claude for Government. The change description also proposed adding hooks, permission rules, and a `proxyAuthHelper` entry to the same file.

```json
{
  "forceLoginMethod": "gateway",
  "forceLoginGatewayUrl": "https://<claude-for-government-host>/gateway-api",
  "env": {
    "DISABLE_TELEMETRY": "1",
    "DISABLE_ERROR_REPORTING": "1"
  }
}
```

**Sign-in keys: keep them here.** Claude Code goes on reading `forceLoginMethod` and `forceLoginGatewayUrl` from this file after the user signs in to the gateway.

**`env` block: applies with a condition.** Following sign-in, a variable in this file is read only if the organization's settings leave it unset. Apart from these variables and the sign-in keys, what Claude Code still takes from this file are the keys it reads from every admin source.

**Hooks and permission rules: don't rely on this file.** The organization's settings, which are set on the **Config** page, supersede the Claude Code policy in the managed settings as soon as a user is signed in. That covers both hooks and permission rules.

**`proxyAuthHelper`: blocking.** Putting it in a system-level file will not keep it active. After sign-in the organization's settings turn it off wherever it is set, along with `apiKeyHelper`, `awsAuthRefresh`, `awsCredentialExport`, `gcpAuthRefresh`, and `otelHeadersHelper`. If the agency's proxy truly needs `proxyAuthHelper`, hold the deployment and discuss it with the agency's Anthropic representative first.